**How long to leave Claude's wait call unanswered**

Zero seconds is the limit whenever a response mixes `wait` with other tools in Anthropic's Python example of a Messages API async tool loop. For a response made only of wait calls, the limit is the lower of a fixed ceiling and the smallest integer `timeout_seconds` found in their inputs. A request for 30 seconds gives 30, while 900 is capped at 600.

```python
MAX_WAIT_SECONDS = 600
{"type": "wait_20261101", "name": "wait", "max_wait_seconds": MAX_WAIT_SECONDS}

# for each wait call
timeout = call.input.get("timeout_seconds")
if isinstance(timeout, int):
    limit = min(limit, timeout)
```

That ceiling is the wait tool's `max_wait_seconds`, stored as `MAX_WAIT_SECONDS`.